**The advisor `max_tokens` figures describe a ratio**

The `max_tokens` benchmark for Claude's advisor tool (`advisor_20260301`, beta), which lets an executor model consult a stronger advisor model, was run on hard reasoning tasks. Those tasks elicit substantially longer advice: about 4,200 to 5,900 tokens on average with no cap, against a typical 1,400 to 1,800 tokens on lighter workloads. Use Anthropic's numbers to size the savings ratio of a cap. They are not a universal baseline for how much an advisor writes.